Long conversations on the Claude API face two problems: they can run into the context window limit, and response quality declines as the history gets longer. Replacing earlier content with a short summary addresses both, since the conversation can run longer while the active context stays small. Claude Platform calls this technique compaction, and its beta threshold compaction feature performs the summarizing automatically.